A security reviewer is examining a colleague's bundled local file server and asks where the descriptor restricts which folders and programs it can reach.

Nowhere. MCPB, the format that packages a local MCP server with its runtime, has no manifest-level sandbox, and the server process runs with full user privileges. The `build-mcpb` skill in Anthropic's mcp-server-dev plugin tells developers: "Sandboxing is entirely your job." It names three duties: validate paths, refuse to escape the configured root directory (`ROOT` in its example) and allowlist spawns, meaning the processes the server starts. The review therefore has to focus on tool handlers, such as this line from the skill's example, where `path` comes from tool input:

```typescript
const text = await readFile(join(ROOT, path), "utf8");
```

The skill points to its `references/local-security.md` for the details.